Shipping an application release on the Eksplane AWS/EKS platform follows an order: a preview through the deploy scripts, then applying non-production changes, with production handed over to the operator, and then the CodeBuild image build, which runs ahead of the release. The skill that carries out this sequence is `deploy`, part of the Eksplane plugin listed in the Claude marketplace.